# Design note: limits on standard setting in the Model Context Protocol

The Model Context Protocol (MCP) project aims to develop a universal standard for model-to-world interactions, so that LLMs and agents can connect with and use external data sources and tools. The MCP Antitrust Policy regards that mission as pro-competitive and was written to avoid antitrust risks in pursuing it. Part of the policy addresses standard setting directly.

**What the project may do.** MCP may establish standards, technical requirements, and specifications for use. The policy groups these under the word "requirements".

**What participants may not do.** Two restrictions apply to participants, meaning those who take part in or contribute to the project:

1. They shall not enter into agreements that prohibit or restrict any participant from establishing or adopting other requirements.
2. They shall not make any effort, direct or indirect, to prevent a firm from manufacturing, selling, or supplying a product that does not conform to a requirement.

A pact among participants never to adopt a competing specification would break the first restriction. Pressure aimed at stopping a firm from selling a non-conforming product would break the second.

**What the project leaves alone.** MCP shall not promote standardization of commercial terms, such as terms for license and sale.

**How the policy relates to law.** The policy calls itself conservative. It is intended to promote compliance with the antitrust laws and is not intended to create duties or obligations beyond what those laws actually require. Wherever the policy and the antitrust laws are inconsistent, the laws preempt the policy and control.